When the three section files of a trial protocol cannot be combined into `waypoints/protocol_complete.md`, the clinical-trial-protocol skill in the anthropics/healthcare repository directs Claude to point the user at the inputs. The user is asked to confirm that `waypoints/02_protocol_foundation.md`, `waypoints/03_protocol_intervention.md` and `waypoints/04_protocol_operations.md` exist and can be read, and the underlying error message is reported on an "Error details" line. This is Step 5's concatenation failure case, headed "Error: Unable to concatenate protocol sections."